Some tool calls in Claude Managed Agents cannot finish until the client answers them. A custom tool's call waits for `user.custom_tool_result`, and a call whose `evaluated_permission` is `ask` waits for `user.tool_confirmation`. Trouble arises when the stream drops during that wait. The `agent.tool_use`, `agent.mcp_tool_use` or `agent.custom_tool_use` event is not replayed, the session goes idle, and neither side moves. A reconnecting client avoids the deadlock by opening the stream, also fetching past events from `GET /v1/sessions/{id}/events`, and deduping by event ID.